Collecting all events of a `.stream()` call into the finished `Message` is one task with three spellings across the Anthropic SDKs for TypeScript, Ruby and Python. A developer who switches among these languages while using the Claude Messages API has to pick the matching helper:

| Language | Helper that yields the complete `Message` |
|---|---|
| TypeScript | `stream.finalMessage()` |
| Ruby | `stream.accumulated_message` |
| Python | `stream.get_final_message()` |